`fast_itpmca` and `fast_otpm` are the two fast mode limiter types in Claude Platform's Rate Limits API. The first limits input tokens per minute, cache-aware, and the second limits output tokens per minute. The Set Workspace Rate Limits endpoint accepts them on a rate limit group whose `group.type` is `model_group`, in addition to the regular model limiter types. A condition applies: they are accepted where the Rate Limits API list endpoints show them for your organization. Setting workspace limits isn't offered on Claude Platform on AWS.